One run of a scheduled Security posture read may span several pages of the Compliance API Activity Feed, and all of them need an identical query. Do not alter the filters or switch `order` between pages. The lower time bound follows that rule too: work it out in UTC when the run begins, URL-encode it, and send it unchanged on each request as `created_at.gte`.